**Q: Total beginner question, sorry! I was about to write a little function that divides character count by some number to guess how many tokens my Claude prompt is. Is there something official instead?**

There is: Claude Platform has a token counting API, so you don't need a homemade approximation. Its usage and examples are documented at `https://platform.claude.com/docs/en/build-with-claude/token-counting.md`. That URL returns Markdown, so a plain fetch works:

```bash
curl https://platform.claude.com/docs/en/build-with-claude/token-counting.md
```

Start from an example on that page and adapt it to your prompt. Token counts also show up in a different place, the `usage` object of a Create a Message response, which includes cache and thinking token counts for that message.